**Review comments on a draft runbook for a Claude Enterprise MCP tunnel**

A platform team drafted a runbook for its MCP tunnel in Claude Enterprise. In its deployment, the setup component of the tunnel stack creates the certificates. The reviewer disputed three lines.

*Draft line: "If we typed the domain or ID wrong during setup, the value is permanent."*

Please rewrite this step. A wrong domain or ID that setup stored is correctable, so the runbook should direct the operator to fix that value.

*Draft line: "Setup is a one-time action, and an old CA can be ignored once it expires."*

Neither half holds. Setup repairs for these tunnels include running setup another time and revoking a certificate authority (CA) that nothing uses. The CA is the credential that signs the proxy's server certificate. Expiry doesn't free its slot: a tunnel allows 2 CA certificates, and each one counts until it is revoked. With both slots taken, setup can fail, or claude.ai displays "Limit of 2 certificates reached".

*Draft line: "Keep the setup token active in case we need a repair."*

A setup token permits the setup component to add, view, and revoke the tunnel's CAs, and it lives for only 1 or 7 days. An Owner (Owner or Primary Owner) creates it in claude.ai and revokes it when setup is finished, and the running install works without it. A tunnel is limited to 20 setup tokens, and an expired token still counts until someone revokes it.

One addition is needed if the team scripts CA work. The tunnel certificate API, through which the setup component adds its CA, is in beta. Code that calls it with a setup token must send this header:

```
anthropic-beta: mcp-tunnels-2026-06-22
```